A mockup for a wind-farm operator's review console shows one list of staff conversations with Claude, a product icon on each row, and a button for editing entries. The developer needs to know which parts are buildable.

The list is, with calls to two Compliance API endpoint families, both limited to Claude Enterprise organizations. `/v1/compliance/apps/sessions/local` returns sessions that run on users' machines. `/v1/compliance/apps/sessions/remote` returns sessions that run in the cloud in Anthropic-managed environments. The console merges the two results.

The icon can come from `product_surface`, the value in responses that identifies the product, such as `claude_code` or `cowork_remote`.

The edit button has to go. Both families are read-only, so the console can display transcripts but cannot change them through these endpoints.